Enforcing brand voice and reporting on performance across channels are among the tasks of one Anthropic plugin for Claude, which also covers content drafting, campaign planning and competitor briefs. Ahrefs, SimilarWeb, Klaviyo, Canva, Figma, HubSpot, Amplitude, Slack and Notion are available to it as connectors. Listed in anthropics/knowledge-work-plugins, the plugin goes by the name marketing.